A university's IT administrator is drafting a checklist before the school gives employees an AI assistant. He wants to know which kinds of safeguards to review, and whether the monitoring products his office already runs will be of any use.

Anthropic's on-demand webinar "Enterprise Readiness: A CISO's Guide to Deploying Claude" groups these safeguards into control families, meaning categories of security controls. It names four that matter in Claude Enterprise: identity and access, data governance, audit logging, and admin policy. The webinar also covers what's new in these controls.

His second question is on the agenda as well, since the session addresses how the security tools an organization already runs can plug in. The administrator can use the four families as the headings of his checklist and watch the webinar to learn how Anthropic describes the controls under each one.